While filling in the allowlist for a recipe assistant, Priya types `scale_recipe`, the name she gave her custom tool, and wonders whether that is the right form. In the Claude Agent SDK, a tool bundled with `create_sdk_mcp_server` gets a longer name: `mcp__<server_key>__<tool_name>`. The `server_key` part is the dict key used in `mcp_servers={...}`.

In Python, her setup looks like this:

```python
from claude_agent_sdk import create_sdk_mcp_server, ClaudeAgentOptions

kitchen_server = create_sdk_mcp_server(
    name="kitchen", version="1.0.0", tools=[scale_recipe]
)

options = ClaudeAgentOptions(
    mcp_servers={"kitchen": kitchen_server},
    allowed_tools=["mcp__kitchen__scale_recipe"],
)
```

Because the key is `"kitchen"`, the full name is `mcp__kitchen__scale_recipe`, with double underscores between the three parts. Priya uses that full form in `allowed_tools`, and also in the `tools` list of any sub-agent (a worker agent defined with `AgentDefinition`) that should use the tool.